**Q: I'm following "Finetuning Claude 3 Haiku on Bedrock" from the Claude Cookbook. I assume the base model setting is just a short Claude 3 Haiku model name?**

It isn't, on either count. In that tutorial, published August 19, 2024, the base model of an Amazon Bedrock finetuning job is given as a foundation-model ARN (Amazon Resource Name). The title names Claude 3 Haiku, yet the Python code uses this identifier:

```python
base_model_id = (
    "arn:aws:bedrock:us-east-1::foundation-model/anthropic.claude-haiku-4-5-20251001-v1:0:200k"
)
```

The model portion of the ARN reads `anthropic.claude-haiku-4-5-20251001-v1:0:200k`, and the region portion is `us-east-1`. The value is passed as `baseModelIdentifier=base_model_id` to `create_model_customization_job` on the `boto3` `bedrock` client. If you copy the code unchanged, that ARN is the base model your job asks for.